**Why your server may not know that a transfer failed**

An MCP server gets no notice when Claude refuses its response during an experimental file transfer, so the server alone may not reveal what went wrong. Comparing the requests that arrived at your server with those that arrived at your storage helps locate the failing step, but that is the second move, for when no reason was given. Begin with the place that can state the reason directly: the tool result shown in Claude Code.